**Gabbiere shows "Verified" in the Claude marketplace. That label is about who the developer is, right?**

Yes. Verified is a developer tier, and the marketplace defines it this way: "Verified plugins come from developers whose identity Anthropic has verified." For Gabbiere, the developer is GLP Labs, so the label tells you that Anthropic has verified the identity of GLP Labs. The definition speaks of the developer's identity and says nothing on how the plugin behaves. As for where the plugin is filed, the Claude marketplace lists Gabbiere under the category "Claude history".